At a ski-rental counter tablet, a customer introduces herself as Priya, gets a friendly welcome, and later asks "What's my name?" as a joke. The app forwards only that last line to Claude, so the request contains no name at all.

The Claude API is stateless: a `client.messages.create` call works from the `messages` it is given. The TypeScript app therefore has to include the earlier `user` and `assistant` turns with every follow-up.

```typescript
const messages: Anthropic.MessageParam[] = [
  { role: "user", content: "I'm Priya, renting skis today." },
  { role: "assistant", content: "Welcome, Priya! What is your boot size?" },
  { role: "user", content: "What's my name?" },
];

const response = await client.messages.create({
  model: "claude-opus-5-6",
  max_tokens: 16000,
  messages: messages,
});
```

After each reply, the app adds the new turns and sends the longer list next time. One exception exists: an app that uses a message thread does not need to resend the full history on each request.